`items.workspaces` describes which of the organization's workspaces a telemetry destination covers. It appears in the `anthropic_beta_telemetry_destinations` data source of the Anthropic Terraform provider and nests three read-only attributes: `all`, `exclude` and `include`. A destination covers a workspace when its `workspaces.type` is `all`, when its `include` list has the workspace, or when its `exclude` list doesn't have it.